**Closing the side door, including calls in progress**

A consultant is finishing a migration for a retail client. During the move, some Claude Code self-hosted runners on Kubernetes were allowed to call the Anthropic API directly. All of them now register through the self-hosted Agent Proxy (public beta) and pass the token check, so he wants the exception gone.

The exception is the `claude-runner-direct-api` NetworkPolicy, which allows port 443 to the Anthropic API for pods labeled `direct-api: "true"`. To close direct API access, he deletes that policy. He then edits the pod template, removing the `direct-api` label and the `api.anthropic.com` hosts entry from `hostAliases`.

Deleting the policy doesn't necessarily end existing traffic, because open connections can stay up. To cut them, he replaces the runners that the policy covered. Finally he runs the egress check script and looks for `PASS` on every line.